**Porting my URL policy from TypeScript to Python. One import line like before?** *In TS both names came from a single module.*

Python needs two lines. For the beta browser toolset in Anthropic's SDKs, a URL policy (your function that approves or refuses `navigate` URLs) uses `ToolError` to refuse and `BetaURLContext` to type its first argument. The TypeScript SDK exports both from one path, with `BetaURLContext` imported as a type:

```typescript
import { type BetaURLContext, ToolError } from "@anthropic-ai/sdk/helpers/beta/toolsets";
```

The Python SDK splits them: `ToolError` lives in `anthropic.tools`, while `BetaURLContext` comes from the browser submodule, `anthropic.tools.browser`.

```python
from anthropic.tools import ToolError
from anthropic.tools.browser import BetaURLContext
```

Rename the option as well, from `urlPolicy` to `url_policy`.